Campaign work on the LGM multichannel sales outreach platform is served by three tools that Claude can call. Their names point to the list of campaigns (`list_campaigns`), the stats of a campaign (`get_campaign_stats`) and the messages of a campaign (`get_campaign_messages`). All three come with the La Growth Machine extension offered in the Claude marketplace.